Residency is a data control on the Claude Platform that applies on the customer's cloud provider. It gives the customer a choice over two locations: where its data is stored and where its requests are processed. Anthropic lists regions in four areas for it, namely Asia-Pacific, Canada, Europe, and the United States.